Claude Desktop v6.28899.2, released on 2026-11-19, improved how the app recovers from a failed Claude Code download. Before this version, the app waited for a restart to try again. With the improvement, it makes another attempt on its own within minutes, so the user doesn't have to restart Claude Desktop to trigger the retry.